The Bubble MCP (beta) is the connection that lets Claude build apps on Bubble, and its tool list in the Claude marketplace includes twelve tools for data, logic and API connections:

```
create_data_type
create_field
create_option
bulk_create_things
create_event
create_action
create_conditional
create_custom_state
create_global_expression
change_workflow_item_type
create_api_call
create_api_collection
```

Ten of these names begin with `create_`; the other two are `bulk_create_things` and `change_workflow_item_type`.